A backend developer at a travel company moves an itinerary generator from Claude Haiku 4.5 to Claude Haiku 5.5. Short trips work, but long ones now fail with a 400 error. Her old code handled replies cut off by `max_tokens` by resending the partial text as the final message of the conversation, under the assistant role.

That pattern is called assistant prefill, and it is the cause. On the Claude API, all current models (Claude Opus 5.5, Claude Sonnet 5.5, Claude Fable 5.1 and Claude Haiku 5.5) return a 400 for a request that ends with an assistant message. Prefill is only accepted on the legacy Claude Haiku 4.5.

Switching to another current model won't help. She should remove the prefill step, raise `max_tokens` (current models accept up to 128K output tokens), and continue any reply that is still truncated with a new user turn.